The BioRender connector is added to a Claude Team or Enterprise organization by an Organization Owner. The Owner navigates to Organization settings > Connectors, uses the Add button to browse all available connectors, finds BioRender in the list, and adds it for the team. People who then use the connector must have an active BioRender account and log in with their BioRender credentials to authenticate the connection.